**Memo: SDK client or `ant` CLI for automated plugin uploads**

*Question.* Our release job uploads to the Claude Platform Plugins API. Should it call the `ant` CLI or an SDK?

*Recommendation.* Use an SDK client with retries disabled.

*Reasoning.* Both tools resend a failed request by themselves unless told otherwise, one call can send the upload up to three times, and the job sees only the final response. An earlier attempt may have stored the files even when that final response means that nothing was stored. The difference between the tools is control. The CLI offers no option to disable retries, while every SDK has a client setting that yields one request per call when it is `0`:

| SDK language | Setting |
| --- | --- |
| Python | `max_retries` |
| TypeScript, PHP | `maxRetries` |
| Java | `.maxRetries()` |
| C# | `MaxRetries` |
| Go | `option.WithMaxRetries()` |

The value belongs on the client that performs the upload.

*If a team keeps the CLI.* Its script has to distrust two final responses: a `429`, and a `409` without an `error_code`. After either one, the script finds out whether the upload was stored before it sends the files again. Skipping that check can leave a duplicate version.

*Requirement for both tools.* Turning retries off does not remove the need for checks, because a `5xx` or a lost response still leaves the outcome open. Those checks are read requests, such as getting the plugin or listing its versions. The job's key therefore needs a read scope together with `write:plugins`.